On rollout day, an operations director faces a list of tools to connect and two camps: one wants Claude able to edit everything, the other wants it connected to almost nothing.

For Claude Tag (Claude working in Slack channels with its own service accounts, on Team and Enterprise plans), the recommended pattern is to grant read broadly and write narrowly. Read-only connections across the tools your teams work in are a sound day-one default. Write access is added per team's access bundle, the package of connections attached to that team's channels, and only where you want Claude Tag changing things. Revisit those grants as it earns trust.

The director might start every tool read-only and give only the support team's bundle write access to the ticket tracker. A connection's `Edit` narrows what it may do by HTTP method and path.